Half-finished campaign workspaces keep circulating at the advertising agency where Jamal is the Claude Enterprise administrator. The creative director wants interns to stop passing theirs around, while account leads should carry on as before. Jamal's current fix is a line in the intern handbook asking them not to.

Claude Enterprise has admin controls for project sharing. A project is a persistent workspace that groups conversations, reference files, and custom instructions. Administrators can turn off project sharing, or turn off public projects, and they can apply either choice to the whole organization or by role.

Because only some people should lose the ability, Jamal turns off project sharing by role. Had the director wanted the rule for everyone, he would apply it to the whole organization. Anthropic recommends reviewing project visibility defaults again as usage grows.